A Python project that creates Claude Managed Agents environments, agents or sessions needs Anthropic's Python SDK available first. The package to get from pip is called `anthropic`, and a script brings it in with the statement `import anthropic`. The install name and the import name match, so there is only one word to remember.

```bash
pip install anthropic
```

```python
import anthropic
```